`organization_id` is a query parameter on the Access Transparency transparency log endpoints (beta, Compliance API), and whether it is required depends on the Compliance Access Key. A parent-organization key must send it, naming one enrolled child organization, or the response is `400`. An organization-level key may skip it; when sent, it has to name that key's own organization. Either the `org_...` tagged ID or the organization UUID is accepted. One request reads one log.

```bash
curl --fail-with-body -sS \
  "https://api.anthropic.com/v1/compliance/transparency_log/checkpoint?organization_id=$CHILD_ORG_UUID" \
  -H "x-api-key: $ANTHROPIC_COMPLIANCE_ACCESS_KEY" \
  -H "anthropic-version: 2026-10-21"
```